Neither the Verification Portal nor a conversation with the account team is an acceptable place for certain companies to declare their existing organization free of protected health information (PHI). These companies leave that confirmation unmade and put Enterprise Frontier Safeguards (EFS) in a new organization on Claude Platform. The instruction is aimed at any company holding both Legacy Zero Data Retention (ZDR) and a Business Associate Agreement (BAA) with Anthropic.